Midway through closing the month, a senior accountant at a chain of clinics with several subsidiaries gets a message from the operations director: can anyone see a first version of profit yet? The close-management skill in Anthropic's finance plugin places that first look on Close Day 3 (T+3), the third business day after month-end.

That day's checklist has her complete all balance sheet reconciliations and post any adjusting journal entries identified during them. She also completes the intercompany reconciliation and elimination entries. The preliminary trial balance and income statement are run on T+3, along with a preliminary flux analysis, meaning a look at variances, on the income statement. Material variances are investigated and resolved. She can tell the director that these figures are preliminary: the checklist leaves tax provision entries and draft financial statements for T+4.